**Labeling an automatic permission decision (TypeScript Agent SDK)**

Some apps approve or refuse tool calls in code and never show the user a prompt. With Agent SDK v0.3.336 or later, such a TypeScript app marks its result with the value `"config"`, which sets the `source` reported by the `tool_decision` event. The other accepted values are `"user_temporary"`, `"user_permanent"` and `"user_reject"`. All four go in the `decisionClassification` field of the `PermissionResult` returned from `canUseTool`.

```typescript
canUseTool: async (toolName, input) => ({
  behavior: "allow",
  updatedInput: input,
  decisionClassification: "config"
})
```